**Who controls whether our listing offers Continue with Claude?**

*Our connector has a published, Verified listing, so I assumed the sign-up dialog was part of the package. Was I wrong?*

Yes. A published, Verified listing is one prerequisite, but it doesn't activate anything. The dialog box that offers **Continue with Claude** when someone adds your connector stays off for your listing until two things happen: you test it with your listing, and you ask Anthropic to turn it on. Anthropic enables it on request.

Plan for both steps after your authorization server handles `idp_hint=claude`, the parameter that Claude adds when a person picks that option. Signing in with Claude is a beta service: it can change and might not be suitable for production use.